An exchange student has just connected idealista, the property search service, to Claude and is unsure how to phrase a request. She needs only a room and does not know how much detail to give.

The idealista listing in the Claude marketplace offers three sample requests, which can be made by voice or text:

- "show me flats with a lift in the Malasaña area of Madrid for under €1,000 a month"
- "find a motorcycle garage in Lisbon"
- "any rooms with a private bathroom and terrace in Florence?"

All three are written in ordinary language and name a type of property and a place. The Madrid example adds a neighbourhood, a feature and a monthly price ceiling, while the Florence example asks for two features. The third request is closest to her case, so she can reuse its wording with her own city and requirements.